`SPIFFE_ENDPOINT_SOCKET` points the SPIFFE client library at the Idira Secure Workload Access (SWA) Agent socket. It is set when a token provider, a function passed to the Anthropic SDK, fetches the JWT-SVID identity token for Workload Identity Federation with the Claude API. In Kubernetes, first mount `/tmp/swa-agent/public` at the same path in the application container with a `hostPath` volume, then set:

```bash
export SPIFFE_ENDPOINT_SOCKET="unix:///tmp/swa-agent/public/api.sock"
```

On VMs and bare metal, the value is `unix:///run/swa-agent/api.sock`.